**Missing Release channel setting or WSL sessions in Claude Desktop**

When the Release channel setting disappears from Claude Desktop, or WSL sessions stop being available, one cause is that the computer has been marked as managed. This happens as soon as an admin sets any one of the device policy (MDM) keys for artifact apps (beta). Features such as WSL sessions stay off on a managed computer unless the admin allows them, and these aren't the only changes that managed status brings.